**The `alerts` property in the `get_alerts` output schema**

`alerts` is the single, required property of the output schema for `get_alerts`, a tool in the Ruby version of the Model Context Protocol (MCP) weather server tutorial. It is an array of objects, and every object carries five required strings: `event`, `area`, `severity`, `description` and `instructions`. In the Ruby MCP SDK it is declared as follows:

```ruby
output_schema(
  properties: {
    alerts: {
      type: "array",
      description: "Active alerts, empty if there are none",
      items: {
        type: "object",
        properties: {
          event: { type: "string", description: "The kind of weather event" },
          area: { type: "string", description: "The area the alert covers" },
          severity: { type: "string", description: "How severe the event is" },
          description: { type: "string", description: "What is happening" },
          instructions: { type: "string", description: "What people in the area should do" }
        },
        required: ["event", "area", "severity", "description", "instructions"]
      }
    }
  },
  required: ["alerts"]
)
```